**Which thinking blocks do I remove after a "bound to a different conversation" 400?**

*Claude Mythos 5.2 flagged one block. Do I delete just that one?*

Delete more than that. This Claude API 400 means the system prompt, tool list or an earlier message changed since the thinking block was produced, and the error locates the block as `messages.N.content.M`. Strip that block along with every thinking block that comes later in the conversation, then retry once.

Two history shapes call for a wider cut. If the history contains `role: "system"` messages, or two consecutive messages with the same role, remove all thinking blocks, including those before the named one. Check for both shapes before deciding where to start stripping.